To see what is inside its SPIRE identity token, the author of a karaoke venue's song-suggestion bot maintains a small throwaway program that splits and decodes the string. One shell pipeline does the same job when verifying Workload Identity Federation with the Claude API:

```bash
spire-agent api fetch jwt \
  -audience https://api.anthropic.com \
  -socketPath /run/spire/sockets/agent.sock \
  -output json \
 | jq -r '.[0].svids[0].svid' \
 | jq -rR 'split(".")[1] | gsub("-";"+") | gsub("_";"/") | @base64d | fromjson'
```

The command asks SPIRE Agent for a JWT-SVID, the workload's signed token, with Anthropic's audience. `-output json` returns a two-element JSON array made of the SVID response and the bundle response, which is why the first `jq` begins at `.[0]` to pull out the bare token. The second `jq` decodes the payload so the claims can be compared with the federation rule. The pipeline must run as an attested process, and it needs a SPIRE version that has the `-output` flag.